A message request to Claude that points at an uploaded file by its `file_id` will fail if the file's lifetime has run out. For example, a file uploaded from Go with a 1-hour lifetime can't serve a message sent the next day. The cause is Files API expiry, which the Anthropic Go SDK (version 1.65.0 onward, no beta header) configures through `ExpiresInSeconds`.